**Q: We're comparing agent platforms at my company. What was ABC Legal's CTO actually looking for when he picked Claude Managed Agents?**

Brandon Fuller, CTO of the legal document delivery company ABC Legal, evaluated multiple frameworks before settling on Claude Managed Agents as the organization's agentic harness. Anthropic's August 17, 2026 customer story lists his specific criteria. The platform had to offer versioning, observable sessions, workspace billing, model selection, memory primitives and MCP wiring for connecting agents to tools. The requirement that mattered most was that there be no infrastructure to babysit.